A `provider` value of `unspecified` is the expected result when a sync source is disconnected from Claude chats. In the Claude Compliance API activity feed (`GET /v1/compliance/activities`), every deletion event for a chat sync source carries that value, so the entry does not tell you whether the source came from GitHub, Google Drive or another provider. What it does give is the tagged ID of the chat-scoped source, in `claude_chat_sync_source_id`. The type of these disconnection entries is `claude_chat_sync_source_deleted`.